**I've built a few webhook agents before. My guess is that in the Sentry autofix quickstart the session loop sits in one module and the GitHub calls sit in another. Is that how it's split?**

That is the split. In the Sentry autofix quickstart for Claude Managed Agents, `src/fixer.ts` runs one session per Sentry issue. It contains the event loop, the startup checks, and the handler for `open_pull_request`, the custom tool that the host server answers with its own GitHub token.

`src/github.ts` covers the GitHub side: the branch protection check and pull request creation. At startup the server checks that an active ruleset requires a pull request for `GITHUB_BASE_BRANCH` and exits if none does. A classic branch protection rule is not accepted for that check.